**Q: My parser crashed on an `owned_projects_access_restored` activity because `user_id` was null. Isn't that field always filled in?**

No. On this Claude Compliance API activity, `user_id` is optional and nullable. It is the tagged ID of the member whose access to their owned projects was restored, and it is given when that member is known. Let your parser accept a string, a null or a missing field.

The activity, named `OwnedProjectsAccessRestored` in the schema, is returned in the `data` array of `GET /v1/compliance/activities` and records that access to owned projects was restored. It includes an `actor`, which can be an `APIActor`, a `UserActor`, an `UnauthenticatedUserActor` or one of nine other kinds. The `id`, `created_at`, `organization_id` and `organization_uuid` fields are optional too.